**Q: What's the POST call for creating a custom role in Claude Enterprise? I'd like to add one with a new permission set.**

No such call exists. The Admin API exposes exactly three custom-role endpoints, and every one of them is a read:

```
GET /v1/organizations/rbac_roles
GET /v1/organizations/rbac_roles/{rbac_role_id}
GET /v1/organizations/rbac_roles/{rbac_role_id}/permissions
```

They return your organization's custom roles, a single role, and the permissions that a role grants. To manage the roles themselves, go to claude.ai organization settings (https://claude.ai/admin-settings). Afterward, your code can read the result through these routes with an Enterprise Admin API key, since they accept `read:members` and the read-only `read:org_audit` scope. Only Claude Enterprise organizations have them, and Claude Console organizations don't.